**When the grader is the one that is wrong**

Consider an eval in which a Claude-powered coding helper keeps losing points for omitting a response field, and the field turns out not to exist. The app's answers were fine, and the error sat in a generated rubric line of the form "the API returns field X". Rubrics can hallucinate just as other generated text can. The safeguard is to spot every criterion that asserts something checkable and compare it with docs or code first, a step best described as verifying the rubric's factual claims.